Chiara's yoga studio software needs an agent whose whole purpose is sending lapsed members a personal email. She can't connect an email service this afternoon, and she fears the first version will have nothing to show.

The launch-your-agent skill for Claude Managed Agents answers this by mocking the connector, a pattern described in its `mock-connectors.md` file. The agent writes schema-true payloads, shaped to the real endpoint's schema, to an outbox, or it calls a stubbed custom tool. The real connector then becomes a one-step swap in v1, the next version.

When delivery is the point of the agent, the v0 deliverable is the message itself. The output file holds the exact Slack message, email or ticket text, or a schema-true payload, ready to paste or send by hand. Chiara proves the content and format that way, and the next version only adds the sending.